**Output token management on the Claude API**

Output token management is the cost lever concerned with how much Claude generates. Claude decides when to stop, so the work is mostly handing it tighter constraints. A prompt that specifies the exact output shape shortens the visible response, and effort reduces tokens spent reasoning. The `max_tokens` parameter is only a backstop, since it cuts a response off without the model knowing the limit.